**Which agent do I fix first when a listed agent's model is retired?**

*I have one Claude Managed Agents agent that lists a second one. The second uses a model that's been retired, and now I can't start sessions on the first, even though its own model is fine. What's the order of repairs?*

Start with the listed agent. In Claude Managed Agents (beta), when an agent that another agent lists is on a retired model, creating a session with the listing agent returns a 400 error.

First, update the listed agent to a supported model, which gives it a new version. Second, update the listing agent so that its list references that new version. The second step is required because a listing agent keeps the old version until you change it.